A Claude Cowork revenue comparison can be extended to prior years with a follow-up prompt. The user points Claude at older board decks, Claude reads those too, and it builds a multi-year comparison. For example: "I also have 2024 and 2023 board decks in the archive folder. Pull those and extend the chart to show a 3-year trend of our growth vs the economy."